Ten minutes before a call with her co-founder, Aisha, who is starting a catering company, finds a website layout she would like to propose. She wants something to show on the call and asks herself how long a first version would take to appear.

WeInc gives a time for its Copy Any Design plugin, which rebuilds the design of a public page, screenshot or mock-up for the user's business. The company says that a preview link arrives in under a minute, usually within half a minute. The link comes back in the chat with Claude, so Aisha shares the page's link, asks for the copy, and opens the preview from the same conversation. These timings are WeInc's own claim. A preview is also separate from publishing: WeInc says that nothing goes public until the user says yes. She does need a WeInc account, which can be created free at sign-in.